**Include completed**

**Include completed** is an option in the sort menu of the Code tab's **Scheduled** page in Claude Desktop on third-party (3P). That page is where users save prompts with a schedule and see how the latest runs went. It leaves out a one-time task that has finished until the user opens the sort menu and selects **Include completed**, which adds such tasks to the list.